After trimming prompts and switching settings, a developer behind a language-tutoring app watches the Claude API bill fall. A week later she cannot say whether the grammar corrections are as accurate as before or whether she simply bought worse answers.

What she lacks is a quality bar. In the `/claude-api cost-optimize` workflow, this is the project's eval, test suite or outcome checks for its LLM calls. Without one, savings cannot be told apart from regressions. Spend is judged as cost per completed task, and a cheaper call that fails still bills its tokens and then the retry.

The workflow looks for such checks in Step 0, before any change is sized, and states what it found at the top of the report. If none exists, the report says so prominently and the developer is asked what outcome check she can provide for the corrections.